**Per-round state writes in eval hill-climbing**

A per-round state write saves a hill-climbing loop's progress each time a round finishes. Hill-climbing here means running a fixed eval on a Claude-powered app, changing something in the codebase and running the eval again. Because the write happens after every round and not once at the end, an interruption does not erase the record of completed rounds. A later session reads `_state.json` together with the `vN/` directories and resumes from precisely the point where the earlier session stopped.